**Which Claude Code routing loses BAA coverage**

Protected health information (PHI) may be processed in Claude Code only where Anthropic's Business Associate Agreement (BAA) applies, and in the terminal that requires a direct connection to Anthropic. A Claude Enterprise organization's HIPAA configuration, which extends the BAA to local Claude Code sessions, does not follow a session that is routed elsewhere. When a member points Claude Code at an LLM gateway or sets a custom base URL, the session still works, but it runs without the HIPAA configuration and is not covered, so PHI cannot go into it.